Arranging the gallery for everyone in a Zoom meeting has two preconditions in the Windows Meeting SDK, as the Zoom plugin for Claude documents them. The first concerns role, since setting the video order for all participants is limited to the host or a co-host. The second concerns sequence: a transaction has to be started before any user is placed into a position. The call that starts it is `SetVideoOrderTransactionBegin()` on `ISetVideoOrderHelper`.

```cpp
ISetVideoOrderHelper* orderHelper = videoCtrl->GetSetVideoOrderHelper();
if (!orderHelper) return;
SDKError err = orderHelper->SetVideoOrderTransactionBegin();  // before AddVideoToOrder
```